**Q: ITAR data in a part I need quoted. What does supplier-quote-request do?**

It blocks before anything is put together. In the Claude for Manufacturing plugin, the supplier-quote-request skill treats ITAR or export-controlled data in scope as a blocking gate, applied ahead of assembling the RFQ package, which is the set of documents suppliers would receive in order to quote.

Claude's instruction under the skill is to leave supplier eligibility unassessed and route the matter to its owner. Restricted technical data is one of the skill's two hard stops, alongside a drawing revision mismatch. Both block rather than warn, and neither can be overridden in conversation; each needs its owner at the plant.